Replacing `claude-mythos-5` with `claude-fable-5` in either model field leaves a valid pair valid, and so does the reverse change. The same holds for `claude-mythos-5-1` and `claude-fable-5-1`, and for `claude-mythos-5-2` and `claude-fable-5-2`. The substitution is safe for pairing only when the version number stays the same. It works whether the model is the executor that performs the task or the advisor that guides it, and each of the two can guide the other. For pairing purposes, the beta advisor tool on the Claude API treats same-version Claude Fable and Claude Mythos as interchangeable.